**`CLAUDE_CODE_USE_ANTHROPIC_GOOGLE_CLOUD`**

`CLAUDE_CODE_USE_ANTHROPIC_GOOGLE_CLOUD`, set to `"1"`, sends Claude Code's model requests to Claude Models on Google Cloud (Anthropic managed). It needs Claude Code 2.1.307 or later. Two companion variables name the project and the workspace. All three go in the `env` block of `~/.claude/settings.json`, with any existing settings kept:

```json
{
  "env": {
    "CLAUDE_CODE_USE_ANTHROPIC_GOOGLE_CLOUD": "1",
    "ANTHROPIC_GOOGLE_CLOUD_PROJECT": "my-project-id",
    "ANTHROPIC_GOOGLE_CLOUD_WORKSPACE_ID": "wrkspc_01AbCdEf23GhIj"
  }
}
```

For a team, the same `env` block goes in a managed settings file on each developer's machine.